**Welcome Memo: What New Engineers Should Know About Fine-Grained Tool Streaming**

Welcome to the team. Our coding assistant shows a file while Claude is still writing it, and it does so with a Claude Platform feature called fine-grained tool streaming. With standard buffered streaming, the API holds and validates each parameter value before sending it back. Setting `eager_input_streaming` to `true` on a user-defined tool in a streaming request removes that step, so the first fragment of a large parameter reaches us sooner.

You will only meet the feature in Messages API code. That is the sole API with listed support, and it is marked Available for all models.

Newcomers sometimes assume that the feature ties us to the Claude API. It does not. The Messages API provides it for all models on Microsoft Foundry, on Claude Platform on AWS, and on Claude Models on Google Cloud in both the Google managed and Anthropic managed forms. Amazon Bedrock appears under two names, Amazon Bedrock and Amazon Bedrock (bedrock-runtime), and the feature is supported under each, again for all models.

If a colleague asks about data handling, give both statuses in full. The feature qualifies for HIPAA readiness. It also qualifies for zero data retention, with restrictions that apply to Covered Models.

The part that needs care in review is parsing. Because the server does not validate the input, the string we assemble from the `partial_json` fragments might be incomplete or invalid JSON, and a response that stops at `max_tokens` can end in the middle of a parameter. Every parse of that string must be guarded.